User namespaces that carry capabilities are needed by bubblewrap and by the seccomp isolation layer of Anthropic Sandbox Runtime (srt). Ubuntu releases from 24.04 on still let `unshare(CLONE_NEWUSER)` succeed by default but remove the new namespace's capabilities. One remedy is an AppArmor profile granting `userns` to the relevant binaries. The other turns off the responsible setting, `kernel.apparmor_restrict_unprivileged_userns`:

```bash
sudo sysctl -w kernel.apparmor_restrict_unprivileged_userns=0
```